**The `terraform/` directory in the Claude apps gateway AWS example**

`terraform/` is a subdirectory of `examples/gateway/aws` in the anthropics/claude-code repository. It provisions the full architecture for running Claude apps gateway on AWS with Amazon Bedrock as the upstream. Provisioning uses a two-pass apply, and `terraform/README.md` is the file that describes it. As with the rest of the directory, these files are a working example rather than a supported production deployment.